**Q: How would I check from Python that Claude can see my remote MCP server's tools at all?**

Attach the server with the MCP connector (beta) and ask the model what it has. This call uses the Python SDK's `client.beta.messages.create` with `claude-opus-5-6`:

```python
client = anthropic.Anthropic()

response = client.beta.messages.create(
    model="claude-opus-5-6",
    max_tokens=1000,
    messages=[{"role": "user", "content": "What tools do you have available?"}],
    mcp_servers=[
        {
            "type": "url",
            "url": "https://example-server.modelcontextprotocol.io/sse",
            "name": "example-mcp",
            "authorization_token": "YOUR_TOKEN",
        }
    ],
    tools=[{"type": "mcp_toolset", "mcp_server_name": "example-mcp"}],
    betas=["mcp-client-2025-11-20"],
)

print(response)
```

Swap in your own Model Context Protocol (MCP) server's `https://` URL and its token, if it requires one. The `mcp_toolset` entry enables all of the server's tools with default configuration, its `mcp_server_name` matches the server's `name`, and `betas` carries the beta header.